An informatics lead at a drug discovery startup needs to know whether a new research app will talk to the team's electronic lab notebook and data warehouse. Claude Science is MCP-native: any MCP server connects, including data warehouses, ELNs (electronic lab notebooks), ticketing and internal services. Tools the rest of the organization already uses work in it too.

Anthropic's product guide lists connectors and extensions in two groups.

**Scientific databases:** Basecamp Research, Phylo, protocols.io, ToolUniverse, Open Targets, Wiley, Clarivate and Owkin.

**Lab and partner tools:** Benchling, Modal, SandboxAQ, Revvity Signals, Boltz, Inductive Bio, Latch Bio, Synthesize Bio, Helix, 10x Genomics, Medidata and BioRender.

She can check her vendors against these names, and a system not listed can still connect if it has an MCP server. Use of MCP tools is gated by the app's human-approval broker.